**The beta header on `/v1/organizations/analytics/usage` and `/cost`**

The Usage and Cost Analytics API, a beta Claude API for historical token usage and cost, requires `anthropic-beta: analytics-usage-cost-2026-08-24` on each request. The legacy endpoints `/v1/organizations/usage_report/messages` and `/v1/organizations/cost_report` needed no beta header. An organization that migrates reuses its existing credential and its `anthropic-version` header. It also keeps the names `starting_at` and `ending_at`, the `[]` suffix on array parameters, the pagination field names, and the token and cost field names.

```bash
curl --globoff "https://api.anthropic.com/v1/organizations/analytics/usage?\
starting_at=2026-09-01T00:00:00Z&\
ending_at=2026-09-08T00:00:00Z&\
group_by[]=model" \
  -H "anthropic-version: 2026-10-21" \
  -H "anthropic-beta: analytics-usage-cost-2026-08-24" \
  -H "x-api-key: $ANTHROPIC_API_KEY"
```